To make supplier bids comparable by construction, a request for quote can mandate the format in which suppliers must answer and set a schedule for replies. Alongside those two items go the plant's standard commercial terms, the current revision of the quality clause list, a demand picture made of history, open demand and forecast volume, and the drawing and specification at a revision verified as current. This is the package assembled by `supplier-quote-request`, a skill in the Claude for Manufacturing plugin.